**We use the advisor tool on the Claude API. How can I see in my traces which model it called and how many tokens that took?**

Look for `anthropic.model_request` spans. API tracing, the Claude API feature that exports OpenTelemetry spans for your requests to a destination you configure, has covered the advisor tool's calls to its model since December 16, 2026. Every call the advisor tool makes to its model has an `anthropic.model_request` span, and that span carries the advisor's model and its token usage. To review advisor consumption, query those spans in your tracing backend and read the model and usage from them.